**`inferenceProvider`, `deploymentMode`, and `disableDeploymentModeChooser`**

These three keys in the Claude Desktop policy restrict the app's sign-in to Claude Console on Claude Desktop v4.16336.0 or later:

* `inferenceProvider`: `anthropic`
* `deploymentMode`: `3p`, meaning a third-party deployment
* `disableDeploymentModeChooser`: `true` for as long as any device runs an earlier version, since earlier versions ignore `deploymentMode`

On Windows, deploy the policy in `HKLM`; on macOS, deploy it as a machine profile. If Claude Code's managed settings have `forceLoginMethod` set to `"console"`, that value can stay.